A DevOps lead automated the setup of workspace spending ceilings for the Claude API, yet some ceilings appear and vanish outside his scripts' runs. He suspects colleagues are clicking through the web interface, and he has been comparing timestamps against his job logs to prove it.

A field in the Compliance API activity feed (`GET /v1/compliance/activities`) saves the comparison. The activities `workspace_spend_limit_created` and `workspace_spend_limit_deleted`, which record a workspace-level API spend limit being created or deleted, both have `request_source`. It takes one of three values: `"admin_api"`, `"console"` or `"unspecified"`. He groups events by this field and looks at the `"console"` entries separately from the `"admin_api"` ones. Because `request_source` is optional and nullable, his grouping also needs a bucket for events where it is null or missing, alongside `"unspecified"`.